WebSearch and Read are the two tools in the architecture diagram of the Claude Agent SDK research agent, an example in Anthropic's `anthropics/claude-cookbooks` GitHub repository. In `claude_agent_sdk/research_agent/architecture_diagram.md`, both branch from a shared node named Tools, which the Research Agent calls. The WebSearch node carries the label "WebSearch", and the Read node carries the label "Read Files/Images", because Read is the tool for reading files and images.